**Q: Reviewing a colleague's PR. Their Claude Managed Agents support bot reads customer messages, and the memory store is attached with no `access` field. I believe omitted means read-only, so it's safe?**

It's the opposite: when `access` is absent, a Claude Managed Agents memory store (beta) attaches as `read_write`, and the agent can change its contents.

For this bot that matters. Customer messages are user-supplied prompts, which count as untrusted input, just like fetched web content and output from third-party tools. If a prompt injection succeeds, it could get malicious text written into the store, and later sessions would read that text as trusted memory. Ask whether the bot really needs to modify this store. If it doesn't, have your colleague set `"access": "read_only"` on the entry in the session's `resources` array.